**Writing a script for Safety Cases and the Activity Feed on Anthropic managed Google Cloud. URL and role?**

Two things need to be right on Claude Models on Google Cloud (Anthropic managed). First, the address: the Activity Feed and the Safety Cases API (beta) use the base URL without the workspace, as do the workspace, usage, cost, and rate limit endpoints. Second, the permissions: there are three predefined IAM roles, and `roles/claude.admin` is the only one of them that allows Safety Cases API calls. That same restriction covers the usage and cost calls, so if your script later pulls usage or cost figures, `roles/claude.admin` is again the predefined role that permits it.